**Q: I approved the supplier emails in Claude for Manufacturing yesterday, then added another supplier this morning. My earlier yes covers them too, right?**

No. The `supplier-quote-request` skill has a send gate, the rule that governs emails to suppliers, and under it a yes covers only the drafts that were shown, addressed to the suppliers they were addressed to. A supplier added afterwards is outside that approval, and so is a chase that has not been drafted yet. Each email to a supplier is also a draft that you, the buyer, send from your own mailbox. That holds for the package cover, a chase, a restatement request, and an award or regret note.